A consulting firm wants an agent to produce market-entry memos. Nobody has ever written down what makes a memo acceptable, but a partner can point to one from last spring and say, "Like that one."

That memo is enough to start from. Claude Managed Agents (beta) supports outcomes, in which an agent iterates on an artifact while a separate grader scores it against a rubric, a Markdown list of criteria that the `user.define_outcome` event requires. When no rubric exists, one way to create it is to have Claude analyze a known-good artifact and then turn that analysis into the rubric.

The firm gives Claude last spring's memo, asks what makes it work, and converts the answer into explicit, independently gradeable criteria. The result goes into the event as `"rubric": {"type": "text", "content": RUBRIC_MD}`.